**What has to be checked off before I undo the host removals at the end of a rollback? The target is a self-hosted Claude Managed Agents release that includes grants.**

The removals in question took the hosts of your `wag` credentials and authorization servers out of the old release's `mcp` lists, `CMA_MCP__ALLOWED_HOSTNAMES` and any other setting that blocked startup by listing them. With workload authorization grants (beta), reversing them comes last, once all of this is true:

1. `agent_identity.wag` is set.
2. Every missing or changed `wag` credential has been replaced.
3. If you restored a backup, each deletion made after that backup has been repeated.
4. If you restored a backup and had stopped an agent's access, that access has been stopped again.

Only then do the hosts return to each place that you took them from.